**Q: We committed `sandbox.excludedCommands` to our repo's `.claude/settings.json`, and on some machines it has no effect. Do settings files override each other for this key?**

They normally merge. Claude Code accepts `sandbox.excludedCommands`, the list of commands to run outside the Bash sandbox, in any settings file, and the entries combine into one list.

Two conditions cause entries to be ignored:

* **Managed or `--settings` keys.** When certain managed or `--settings` keys are set, Claude Code ignores entries in `.claude/settings.json` and `.claude/settings.local.json`.
* **Environment scrubbing.** On Linux and WSL2, Claude Code ignores the whole list while `CLAUDE_CODE_SUBPROCESS_ENV_SCRUB` is set to `1`.

On the affected machines, check the managed settings, any `--settings` flag, and that environment variable.